**We run some of our Claude API traffic on Priority Tier, and I assumed the Admin API cost report would include it. I can't find those charges anywhere. Did I forget a parameter?**

You didn't forget a parameter. Priority Tier costs use a different billing model, and they never appear in the Admin API's cost endpoint, `cost_report`. Any total that you build from that endpoint leaves Priority Tier spending out.

What you can still track is consumption. The usage endpoint, `usage_report/messages` (the Messages Usage API), does report Priority Tier usage, so you can follow the tokens that this traffic consumes. It covers usage only, though, and won't give you Priority Tier costs either. If you pass `cost_report` figures to finance, label them as excluding Priority Tier.